**Q: I've been burned by tools that flag a job red and leave me to work out why. How does the customer-inquiry-intake skill report it when an RFQ is beyond what our plant can do?**

It names the exact problem. The customer-inquiry-intake skill in Anthropic's Claude for Manufacturing plugin checks each RFQ against the plant's constraints and tells Claude to report every violated constraint specifically, never as a general fail. The skill contrasts two wordings. "0.0005 in true position is below this plant's demonstrated capability on this process" is actionable, because it identifies the requirement and the limit it runs into. "does not meet plant capability" is not actionable. If several constraints are violated, each one is reported specifically.